**Q: A colleague is logging in from Claude for Outlook, and the browser page says "Signed in as" where our company name should be. Can she go ahead and approve?**

Not yet. During Claude for Microsoft 365 sign-in, "Signed in as", or "Authorizing for" with another organization's name, means the browser is signed in to a personal account or another Claude organization. She should select "Switch organization", pick yours, and only then select "Authorize". If switching isn't possible, she selects "Decline", logs out of claude.ai, and signs in with her work Claude account; you, as admin, invite or provision that account. If she already authorized, she starts over by selecting "Logout" in the add-in, which permanently deletes her saved Outlook conversations, writing style, and what Claude has learned about her writing.